`CLAUDE_CODE_NONBLOCKING_STDOUT`, set to `1`, makes Claude Code write terminal output through a second non-blocking file descriptor. A terminal that stops reading then can't freeze Claude Code mid-session; a paused tmux control-mode pane and a stalled SSH connection are two such cases. The environment variable applies on macOS, Linux, and WSL when stdout is a terminal, and it requires Claude Code v2.1.261 or later.

```bash
export CLAUDE_CODE_NONBLOCKING_STDOUT="1"
claude
```